A team lead named Oskar sees that three of his organization's cases about flagged messages are finished, and he wants to know whether his team answered them or ran out of time.

The Claude API's beta List Review Cases endpoint (`GET /v1/compliance/review/cases`) gives each case a `status` object. Type `open` means Anthropic is waiting for a response, and `closed` means it has stopped waiting. A closed case stays closed and carries a `reason` that doesn't change afterwards:

- `responded`: Anthropic recorded a response.
- `window_ended`: the time to respond ended with no response.
- `ended_by_anthropic`: Anthropic ended the case before that time was over.

```json
"status": {
  "type": "closed",
  "reason": { "type": "window_ended" }
}
```

Oskar looks for `window_ended` to find the unanswered cases whose time ran out. New reason values can appear, so his report must accept a value it doesn't know.